# Annotated Walkthrough: From Builder Chain to `Message` in the Anthropic Java SDK

The program below sends one prompt to Claude Opus 5.6 through the Claude API.

```java
import com.anthropic.client.AnthropicClient;
import com.anthropic.client.okhttp.AnthropicOkHttpClient;
import com.anthropic.models.messages.Message;
import com.anthropic.models.messages.MessageCreateParams;
import com.anthropic.models.messages.Model;

AnthropicClient client = AnthropicOkHttpClient.builder()
    .fromEnv()
    .build();

MessageCreateParams params = MessageCreateParams.builder()
    .maxTokens(1024L)
    .addUserMessage("Hello, Claude")
    .model(Model.CLAUDE_OPUS_5_6)
    .build();

Message message = client.messages().create(params);
```

**The builder chain.** `MessageCreateParams.builder()` opens the request. The next three calls supply the token limit, the user's text and the model, and `build()` finishes the object. `MessageCreateParams` and `Model` both belong to the package `com.anthropic.models.messages`.

**The model argument.** `Model` is an enum-like class, so it has no builder and no `toBuilder()` method. A value is chosen from its constants, or obtained with `of()` when no constant exists for it. Union classes, which hold one of several alternative types, share that lack and are created by static methods such as `ContentBlockParam.ofText()`.

**The last line.** Requests follow one pattern throughout the SDK: an instance of a `Params` class goes into the corresponding client method, and the response comes back deserialized as a Java object. Here the input type is `MessageCreateParams` and the output type is `Message`.

**Leaving a line out on purpose.** `JsonMissing.of()`, from `com.anthropic.core.JsonMissing`, forces a required body parameter or property to be omitted when passed to its builder method. With `.messages(JsonMissing.of())` in place of the user message, `create()` gets an error from the API. Only some required parameters allow this. Omitting `model` or `maxTokens` makes `create()` and `createStreaming()` throw an exception, and `createStreaming()` throws for omitted `messages` as well.